`/hygiene-status` is a command included in MSApps Mac Agent Hygiene, the Claude marketplace plugin that keeps a Mac running Claude Code agents from filling its disk. The command gives a disk hygiene snapshot for the Mac. That snapshot covers four things: free space, caches, stale worktrees and the state of the LaunchAgent, which the plugin runs daily.

```
/hygiene-status
```